What a Model Context Protocol (MCP) tool's description claims about its behavior should not be relied on unless it came from a trusted server. Tools are server-offered functions that an AI model executes, and they amount to arbitrary code execution, so caution extends to the way they are described. One example MCP gives of such behavior descriptions, untrusted by default, is annotations.